**`icons` on an MCP `Prompt`**

`icons` is an optional field of `Prompt` in the Model Context Protocol (MCP) specification, version 2026-07-28, holding a set of sized icons that the client can display in a user interface. Clients that support rendering icons MUST support at least `image/png` and `image/jpeg` (along with `image/jpg`). They SHOULD also support `image/svg+xml`, which is scalable but requires security precautions, and `image/webp`.

```json
"icons": [
  {
    "src": "https://example.com/review-icon.svg",
    "mimeType": "image/svg+xml",
    "sizes": ["any"]
  }
]
```